Before a planning meeting, product manager Ibrahim wants to shortlist Claude Code plugins for his developers. He has only a browser open, and he would like some sign of how widely each plugin is used.

Claude Marketplace suits this. It is on the web at claude.com/marketplace/plugins and lets him search the full plugin catalog without starting a Claude Code session. It shows install counts, so he can compare candidates, and it marks some plugins **Anthropic verified**. Only some carry that label, and most plugins in the official `claude-plugins-official` marketplace come from partners and other authors rather than from Anthropic.

When the team picks a plugin from the official marketplace, a developer installs it in a Claude Code session with a command like `/plugin install commit-commands@claude-plugins-official`.